Calling a plugin `test-plugin` gets it held for an Anthropic reviewer in the Claude plugin directory, because the name consists purely of generic words. That hold is titled **Name may be confused with an existing listing**. A developer's own distinctive product or project name is the right basis for a name. Calling the plugin just `test`, `mcp`, `plugin`, `official`, `anthropic`, or `claude` uses a reserved word as the entire name and prevents submission. So does a marketplace name reserved for Anthropic or anything posing as official, and validation reports these as **Name is taken**.